An `auth` result of `FAIL` from the `doctor` command of a Claude Enterprise MCP tunnel client calls for a second run before any edits. The `auth` check tests the connection to Anthropic, and a deployment at Anthropic can make it fail for a short time. A repeated `FAIL` is the cue to review the forward proxy's address and the forward proxy settings, and to find the message among the tunnel client errors.